Changes fail now and for every key, while reads fail later and only for outside keys. Sandbox code that deletes a memory, updates or archives a memory store, creates either one, or redacts a memory version through the Claude API gets 403 today. Reading a store, a memory or a version brings 403 with a key from outside the session's organization, phased in starting December 14, 2026. These are the memory store rules for `limited` cloud sandboxes in the Claude Managed Agents beta.